The demo went well, yet the purchasing team at a large retailer sent the finance lead of a logistics startup questions that barely mention features. He wants to know whether this is normal. Anthropic's Founder's Playbook, a guide to building an AI-native startup, says it is characteristic of the Scale stage, the phase after Launch. Public investors, analysts, regulators, enterprise procurement teams and acquirers apply greater pressure and greater skepticism, because the stakes are higher. The guide says both the product and the organization have to withstand external scrutiny. Reviewers look at the capabilities of what the company built, and also at what surrounds it: governance, compliance posture, financial controls and strategic narrative. Preparing for such a buyer therefore covers those four areas as well as the product.